**How to archive a session thread in the Claude API**

To archive a thread in the Claude API's beta sessions API, a client sends a POST request rather than a GET. The URL names the session by its ID, then the thread by its ID, and finishes with the word `archive`:

```http
POST /v1/sessions/{session_id}/threads/{thread_id}/archive
```

The endpoint that handles this request is Archive Session Thread.